A goal, a desired outcome and a cadence are what a person supplies when delegating to Anthropic's knowledge work agent. Given those three inputs, Claude sets out the steps and performs the work, and Anthropic says the person is kept involved at every step. This is how the company explained, on June 5, 2026, the way to use Claude Cowork in the Claude desktop app.